**One bad language server entry skips the file**

A single invalid entry is enough for Claude Code to skip a plugin's `.lsp.json`, the file where its LSP servers are declared. The problem surfaces once the plugin is loaded, as the message `Invalid LSP server config for ".lsp.json"` on the `/plugin` **Errors** tab. That tab is the place to verify the file. A clean validation run proves nothing about it, since a broken `.lsp.json` gets through `claude plugin validate`.